A translator who taught himself to make small tools for his own work looked for talks by individual makers from different countries, preferably with something in Japanese.

The Builder stage at Code with Claude: Extended Tokyo, on 11 June 2026, listed sessions of that kind. Jason Tangen of the University of Queensland was scheduled for "What happens when domain experts can finally build" at 10:00–10:30. Yuta Hayashi of Determinant, Inc. had "How to integrate Claude into your daily life" at 11:30–12:00, presented in Japanese. "Same model, three different worlds: Japan, India, Australia" was set for 13:15–13:45, with Jason Bigman of Anthropic, Rye Smith of Spruik Co., Sumeet Doshi of HaemoLink and Yuta Hayashi. Anthropic billed the stage as working demos, real code and the techniques behind each.